**Q: I sent srt an update with `credentials.sigv4` in it mid-run and nothing seemed to happen. What am I missing?**

Check how you started it. In the Anthropic Sandbox Runtime (srt), a `credentials.sigv4` change sent over `--control-fd`, the descriptor that carries config updates while the command runs, takes effect on the next request only if srt started with a `credentials` block. The signing hook is installed only in that case, so if the startup config had no `credentials` block, there is no hook to pick up your change.

When the hook is installed, it reads the policies per request rather than capturing them, which is why later updates reach it. Start srt with a `credentials` block if you plan to change the `sigv4` policies at runtime.